# Comparison: resolving a standard in ELA, Science and Social Studies

Anthropic's `k12-lesson-plan-creation` skill, part of the k12-teacher-skills repository, begins its work with the Learning Commons Knowledge Graph by resolving an academic standard with `find_standard_statement`. The parameters and the follow-up tools differ by subject.

| | English Language Arts (ELA) | Science |
|---|---|---|
| `academicSubject` | `"English Language Arts"` | `"Science"` |
| Example codes | RL.4.3, RI.6.6, RF.1.2b, W.8.1, L.5.4 | `MS-LS2-3`, `3-LS1-1`, `HS-PS1-1` |
| Available tools | `find_standard_statement`, `find_learning_components_from_standard` | `find_standard_statement`, `find_curriculum_lessons`, `find_materials_for_lesson` |
| Placement of the statement | Section 1, verbatim | Section 1, verbatim |

ELA has two listed tools and Science has three, with only `find_standard_statement` in common. A Science code is a Performance Expectation from the Next Generation Science Standards (NGSS). Both subjects require the statement text exactly as written in Section 1 of the lesson plan.

The sharpest difference concerns `find_learning_components_from_standard`. ELA lessons use it, while Science lessons must not call it, since it returns no data for science standards. The skill says the same of `find_standards_progression_from_standard` and rules out calling it for Science too.

Social Studies differs in another parameter. In general the skill passes `jurisdiction`, meaning the U.S. state, when it is known. For Social Studies, `jurisdiction="<state>"` is required alongside `academicSubject="Social Studies"`, because the Knowledge Graph holds those standards only under the state and never under `Multi-State`.